**Q: Does the `/people-report` skill in Anthropic's HR plugin cover employee survey stuff like eNPS, or am I misremembering?**

You remember correctly. Engagement is one of the key metric categories in the people-report skill, which ships in the human-resources plugin of Anthropic's knowledge-work-plugins repository, and eNPS (Employee Net Promoter Score) is on its list. The category has four entries in all: survey scores and trends, eNPS, participation rates, and open-ended feedback themes. The first three are numeric measures, while the last covers the themes found in employees' open-ended feedback.